# How to Set Up the S&P Global Plugin in Claude Cowork

**Before starting**

The S&P Global Plugin and its skills need access to S&P Global data. According to the How to Use part of the plugin's README, that access comes from either a Capital IQ Pro subscription or an S&P Global LLM-ready API subscription. The LLM-ready API connects to Claude or other applications through its MCP server, and the setup steps are at docs.kensho.com/llmreadyapi/mcp/third-party/claude.

Cowork, a tab in the Claude Desktop app, adds two prerequisites: a paid Claude plan (Pro, Max, Team or Enterprise) and the Claude Desktop app for macOS or Windows.

**Installing**

1. Open Claude Desktop and go to the **Cowork** tab.
2. Click **Customize with Plugins**.
3. In Browse Plugins, select **Personal**.
4. Click the plus sign "+" to add the plugin.
5. Authenticate with your S&P Global credentials when prompted.

**Using the skills**

After installation, describe what you need in natural language, and the skills activate automatically when they are relevant. To invoke a particular skill explicitly, type / in the chat, which shows the available commands.

**Adapting the plugin**

Click **Customize** while viewing the installed plugin to fit it to your firm's workflows, templates or terminology. The README encourages such changes and treats the skills as starting points whose prompts, outputs and workflows can be adapted.

**Checking the results**

The skills come as-is, with no guarantee that generated outputs and data are correct. The README instructs users to always verify LLM-generated outputs for correctness.